**Q: Code in our Managed Agents sandbox calls the Claude API directly and everything works today. A teammate says it will break. Is that true?**

It can, if the sandbox is a `limited` cloud sandbox. In Claude Managed Agents, which is in beta under the header `managed-agents-2026-04-01`, the Claude API rejects some of the calls that code inside a `limited` sandbox sends to it. Many of the affected calls are still accepted until December 14, 2026, which may explain why you have seen no errors. A call that succeeds now therefore tells you little about whether it is restricted. Find the Claude API calls that your sandbox code makes, and move the affected ones out of the sandbox ahead of December 14, 2026.